A long investment committee document needs to match the firm's standard template and stay consistent from one section to the next. Claude can do both while writing the content itself, which covers the financial analysis, the market research and the rationale for the investment. Generating this kind of committee documentation is the investment memo use case of Claude for Financial Services.